Delba de Oliveira's July 22, 2026 article "Building verification loops in Claude Code with skills" has advice for developers who struggle to articulate a verification check. It suggests asking Claude for best practices first and editing from there. The developer's version probably differs on a few specific points, and the article says those differences are exactly what should be captured.